**Q: What standards does the ux-copy skill in Anthropic's Design plugin hold interface text to?**

It sets five principles for UX copy:

1. **Clear:** the text says exactly what it means, with no jargon and no ambiguity.
2. **Concise:** it uses the fewest words that still convey the full meaning.
3. **Consistent:** the same things get the same terms everywhere.
4. **Useful:** every word helps the user accomplish their goal.
5. **Human:** in the skill's words, "Write like a helpful person, not a robot."

Concise here is tied to keeping the full meaning, so the principle asks for the shortest complete wording. The skill writes and reviews interface text and is part of the Design plugin in anthropics/knowledge-work-plugins on GitHub.